**Do I need to re-run my quality evaluations after enabling `cache_control`?**

*We're about to switch on prompt caching in the Claude Messages API. I'm nervous that resuming from a cached prefix makes the output shorter or different somehow.*

Prompt caching has no effect on how output tokens are generated. The response that comes back is identical to the one you would receive if caching were not used, so caching itself gives you no change in output to evaluate.

The feature works on the input side. It lets the API resume from a specific prefix of your prompt, which cuts processing time and cost when prompts repeat or share consistent parts. You will see it in the `usage` fields, such as `cache_read_input_tokens` and `cache_creation_input_tokens`, and not in the content of the reply.